A hobbyist's forecast tool stores nothing: it looks up the weather and replies. When Tomás wants it to ask "Which Springfield?" partway through a call, a friend suggests adding Redis so that any of his servers can pick up the reply.

That would work, and the Model Context Protocol (MCP) proposal SEP-2322 (Multi Round-Trip Requests, created 2026-02-03) lists it as an existing approach. A persistent storage layer such as PostgreSQL, Redis or DynamoDB lets several server instances match an elicitation response, meaning the user's answer, to the original tool call. The proposal calls this extremely expensive, especially for ephemeral tools, which accumulate no server-side state and may have no such layer already. A weather tool is its own example.

SEP-2322 proposes handling such questions without shared storage. It is Final and kept as a historical record; the current MCP specification holds the authoritative requirements.